A head of planning notices that his credentialed planners lose part of every week to updating client records and handing out to-do items. He would like to hear from someone who runs a similar team.

A customer quoted on Anthropic's Claude for Financial Advisors page raised the same complaint. The customer said they did not want their CFPs (certified financial planners) spending hours every week laboring over updates to the CRM, the client relationship system, and over task assignments. They wanted planners talking to clients and engaged in the planning itself, because that is the part clients truly value.

The customer's verdict on the product was: "Claude for Financial Advisors is the first thing I've seen that sits on top of the whole stack and does that work across it, with the compliance controls we need built in." The stack here means the firm's set of software systems.